**Local Microsoft 365 connector, Claude Desktop on 3P. Which hostnames do I open?**

Once the local Microsoft 365 connector is configured in Claude Desktop on third-party (3P), your perimeter firewall has to let devices reach:

* `login.microsoftonline.com`
* `graph.microsoft.com`
* the SharePoint and OneDrive hosts of your own tenant
* `*.svc.ms`

Allow them even if the app's **Egress** list, the allowlist that it computes from your settings, doesn't show them, because that list can skip this connector's hosts. For GCC High or DoD, take the hosts from the network hosts step of the local connector's setup instructions, which gives them separately. The remote Microsoft 365 connector has its own list of required hosts.